**`organization_id` with a Compliance Access Key**

`organization_id` is the query parameter that picks the single organization a Plugins API or Connectors API read targets in Claude Enterprise. It takes a linked organization's UUID or `org_`-prefixed ID. Omitted, a parent-wide key reads the linked organization it was created in. A key with no organization of its own must always send it, and a key restricted to one organization reads only that one.

```bash
curl --fail-with-body -sS \
  "https://api.anthropic.com/v1/organizations/connectors?organization_id=91012d09-e48b-438e-a489-1bebfd8fa6f9" \
  -H "x-api-key: $ANTHROPIC_COMPLIANCE_ACCESS_KEY" \
  -H "anthropic-version: 2026-10-21" \
  -H "anthropic-beta: ce-connectors-2026-09-16"
```

The Connectors API is in beta and unavailable with HIPAA readiness enabled.